Before a model migration or a prompt rewrite, a developer needs some way to run a Claude app against test inputs and grade each output. If the repository contains nothing that does this, the `/claude-api build-eval` workflow in the Claude API skill avoids starting from a blank file. It copies in a ready-made script and fills in three functions, `loadCases`, `runCase` and `gradeCase`. Either `node` or `bun` can run the result. That script is `runner-scaffold.mjs`, shipped under `shared/evals/report/`.